Output of `2.1.285 (Claude Code)`, or any higher number, tells an administrator that a computer's Claude Code installation meets the minimum for Claude Enterprise's HIPAA configuration, a minimum that Anthropic increases as time goes on. A lower number means the installation needs an update. Getting this output takes one terminal command, and there is no shell-specific variant to remember, because Bash, Zsh, and PowerShell all accept the same text:

```bash
claude --version
```